# Worked example: reading read-only changes on an agent proxy profile

An administrator edits the GitHub access of a Claude Code agent proxy profile, a reusable bundle of access policy. The Compliance API feed (`GET /v1/compliance/activities`) records a `ccr_agent_proxy_profile_updated` activity with this entry in `github_access_changes` (the values are illustrative):

```json
{
  "access_mode": "list",
  "github_installation_id": 42,
  "repo_count": 5,
  "repos_truncated": false,
  "repos_added": ["acme/docs"],
  "repo_ids_added": [2002],
  "repos_removed": ["acme/api"],
  "repo_ids_removed": [1001],
  "read_only_repo_count": 1,
  "read_only_repo_ids_added": [1001],
  "read_only_repo_ids_removed": [2002, 3003],
  "read_only_repo_ids_truncated": false
}
```

**Repository 1001** is in `read_only_repo_ids_added`, so the profile can now read it but cannot write to it. It is also in `repo_ids_removed`, which is where a previously writable repository shows up unless the access mode was "all".

**Repositories 2002 and 3003** are in `read_only_repo_ids_removed`. That field covers two outcomes: the profile gained write access, or it lost read access. Since 2002 is also in `repo_ids_added`, it became writable. The read-only field alone does not settle which outcome applies to 3003.

**The totals.** `read_only_repo_count` says one repository is read-only after the change. Each read-only list holds at most 100 IDs, and `read_only_repo_ids_truncated` is false, so neither was capped. The count is left out when no read-only repositories existed before or after, or when the number is not known. In that case the truncation flag is left out too and `read_only_repo_ids_removed` is empty.

The matching above uses numeric IDs because they are the authoritative identity, against which access is enforced. "acme/api" is only a label captured when the event was recorded, and it may trail a rename.